**Q: How do I get my work out of Claude Design? I need slides for a meeting, and a teammate wants it in Canva.**

Both are covered by the "Export" button, which sits in the upper right corner when you're viewing your project. The formats are:

- Download as .zip
- Export as PDF
- Export as PPTX
- Export to Google Slides
- Export as standalone HTML

For slides, choose PPTX or Google Slides. For your teammate, use the same button to send the design to Canva. The other tools you can send to are Adobe Experience Manager, Adobe for Creativity, Adobe Journey Optimizer, Base44, Gamma, HubSpot, Hyperframes, Lovable, Miro, Netlify, Replit, v0, Vercel, and Wix.